Developers building AI agents on the Anthropic API already had features such as web search and citations before May 22, 2025. On that date Anthropic expanded this agent-building toolkit with four more capabilities, released in public beta: extended prompt caching of up to one hour, the Files API, the MCP connector (MCP is the Model Context Protocol) and the code execution tool.